Customer records from a furniture retailer have turned up outside the company, yet the analyst investigating finds no malware on any machine and no invalid logins. The sales team's AI agent can look up customers and can also send outside email. Anthropic's guide "Zero Trust for AI Agents" describes a pattern that fits: the tool chaining attack, in which attackers trick agents into combining legitimate tools in harmful sequences. Its example is chaining a secure internal CRM (customer relationship management) tool with an external email tool to exfiltrate customer data that neither tool would expose alone. The guide explains why such misuse goes undetected. Every command executes through trusted binaries under valid credentials, so host-centric monitoring, which watches the machines themselves, sees no malware.